CLUE (Claude Looks Up Evidence), Anthropic's Claude-powered detection and response platform, completes in three to four minutes what would take hours of manual correlation work, according to Anthropic. The company also reported that across investigations CLUE averages 25 tool calls and nearly 11 queries per session. Anthropic described that as far more than an analyst could reasonably execute manually, and as having higher precision.